Any client able to reach the self-hosted Agent Proxy in Claude Code may see the text of a block or a custom answer, because those come before a session has been checked. Treat that text as visible to every such client and limit its content accordingly. When the response repeats something from the request, escape it first. These precautions apply to the proxy's request hook, the operator-written program or script that produces those blocks and answers.